**Check the forward proxy before replacing a setup token**

Order matters when the setup component of an MCP tunnel in Claude Enterprise is refused as unauthenticated. Start by finding out whether a forward proxy strips `anthropic-beta`, and make it forward the header if so. Only with that ruled out is the token at fault: it has stopped being valid, or a Developer API key or connect token was supplied where a setup token belongs, and setup must be run with a new one. This sequence applies to status 401, while `it has no credential` goes straight to a new token.